# How to Write Up a Risk

These steps follow the `stakeholder-update` skill in Anthropic's product-management plugin, found in the anthropics/knowledge-work-plugins repository on GitHub.

**Write five statements, in order.** The skill supplies a sentence pattern for each:

1. State the risk clearly, with its cause: "There is a risk that [thing] happens because [reason]"
2. Quantify the impact: "If this happens, the consequence is [impact]"
3. State the likelihood, with evidence: "This is [likely/possible/unlikely] because [evidence]"
4. Present the mitigation: "We are managing this by [actions]"
5. Make the ask: "We need [specific help] to further reduce this risk"

**Classify the risk with ROAM.** The name of this risk management framework comes from its four categories, and each one calls for a particular record. Resolved applies when the risk is no longer a concern; document how it was resolved. Owned applies when someone is actively managing an acknowledged risk; state the owner and the mitigation plan. Accepted applies when the team knows the risk and chooses to proceed without mitigation; document the rationale. Mitigated applies when actions have brought the risk down to an acceptable level; document what was done.

**Check the draft against four common mistakes.**

- Burying the risk in good news. An important risk should lead the update.
- Being vague. "There might be some delays" should be replaced by what, how long and why.
- Offering no mitigation. The skill expects every risk to come with a plan.
- Waiting too long. In the skill's words, "A risk communicated early is a planning input. A risk communicated late is a fire drill."